**A Claude plugin for federated learning work**

Converting training code for federated learning, diagnosing jobs, handling federated statistics, and optimizing and reporting with Auto-FL are the areas that one Claude marketplace plugin says its skills cover. Someone browsing plugins on claude.com for these tasks will find it under the name NVIDIA FLARE. Its skill descriptions shorten that name to NVFLARE, and the skill names begin with `nvflare-`.